Send now is an option that Claude Desktop v1.52386.0 (2026-09-10) put on messages sent while Claude is still replying. Such messages began to wait in the conversation, looking like sent messages, and the first waiting message offered Send now, which stops the current reply and sends that message next. The same release made Cmd/Ctrl+Enter send a message right away, interrupting the current turn.